Kenji wants Claude to keep tending his firmware branch's pull request while he tests hardware, but it replies that it can't follow the branch.

That ongoing work on a pull request is called a watch in Claude Code. `/ship` opens a pull request and Claude keeps working on it, while `/steward` starts a watch on one that's already open. The messages `I can't watch the branch with git alone` and `I can't watch this branch:` mean that none of the checkout's remotes is on a GitHub host that the GitHub CLI, `gh`, is signed in to.

If Kenji's repository is on GitHub Enterprise, he runs the following in his shell and then runs the command again:

```bash
gh auth login --hostname HOST
```

On another host, the message or the lines above it say what to fix, such as pushing the branch first.